Forecasts for a language-learning app keep overshooting the bill. The spreadsheet assumes that reusing a stored lesson prompt costs a tenth of the normal input price on every model the app might use.

That flat rate is the error. With prompt caching, the price of a cache read is a share of the base input price, and the share depends on the Claude model:

- 2.5% on Claude Fable 5.2, Claude Mythos 5.2, Claude Fable 5.1 and Claude Mythos 5.1
- 5% on Claude Opus 5.6, Claude Opus 5.5, Claude Sonnet 5.6 and Claude Sonnet 5.5
- 10% on other models

The spreadsheet needs a rate for each row. Claude Sonnet 5.6, at $2 per million input tokens, works out to $0.10 per million cached tokens read, half of what the flat assumption predicted.